**Q: AI Agents for GoHighLevel plugin: which connector, and what host?**

The connector is named Makebox Ghl, and it connects to `mcp.makebox.ai`. It is the first item under "What's included" on the plugin's page in the Claude plugin marketplace. AI Agents for GoHighLevel is a MakeBox plugin for viewing, instructing, scheduling, reviewing and switching on GoHighLevel AI agents. Makebox Ghl is the one connector shown for it, and it is listed alongside the plugin's eight skills, among them `create-ai-agent`, `show-ai-agents` and `switch-agent-mode`.